**Messages API: successor to Text Completions**

The Messages API is the Claude API interface to use in place of the legacy Text Completions API. Newer models and features don't support Text Completions. With the move from API version `2023-06-01` to `2026-10-21`, Text Completions is removed from four SDKs, namely TypeScript, Go, Java and Ruby, and from the `ant` command-line tool. Code in those tools that still calls it has to be rewritten against Messages.